**I assumed the Trussi AI plugin could only show today's calendar. Is that the limit?**

No, that assumption is mistaken. The Trussi AI plugin, which connects the Trussi roofing CRM to Claude, can show schedules for any day or date range, and it covers three kinds: calendar, labor and delivery schedules. Beyond schedules, it can read activity timelines, both for a project and for an individual user. It can also run the reports you have saved in Trussi, so you can ask Claude for one of your saved reports in the chat.